**Why the turn keeps going after some Claude Code hooks say no**

On `PreToolUse` and `PostToolUse`, a prompt hook's `ok: false` ends the turn by default, and only `continueOnBlock: true` makes Claude Code hand the `reason` to Claude and carry on. One hook type gets the carry-on treatment automatically: the agent hook, `type: "agent"`, whose negative answer is treated like that of a prompt hook with the option enabled on the same event. There is no `continueOnBlock` field to set on it. Because agent hooks are experimental and may change, production workflows should prefer command hooks.